At a travel company, an agent pauses to ask a supervisor about unusual refunds. Oluwaseun's server keeps a stream open until the supervisor replies, and every restart of that process loses the wait.

Streaming is convenient in development, but holding an HTTP connection open while a human reviews does not scale and does not survive process restarts. The production pattern in Claude Managed Agents is a webhook, which drives human-in-the-loop work without a long-lived connection.

Oluwaseun registers a webhook in the Console that fires on `session.status_idled`. That event means the agent is either done or waiting on a tool result, so his handler cannot assume which. When it fires, his server inspects the session's events and puts any pending escalation in front of a reviewer. Managed Agents also has a `session.budget_reached` webhook.